`speed="fast"` is the argument that turns on fast mode, the higher output rate for supported Claude models, in the Python SDK for the Claude API. It sits at the top level of `client.messages.create`, beside `model` and `max_tokens`. This example uses Claude Opus 5.5 and prints the text blocks of the response:

```python
client = anthropic.Anthropic()

response = client.messages.create(
    model="claude-opus-5-5",
    max_tokens=4096,
    speed="fast",
    messages=[
        {"role": "user", "content": "Refactor this module to use dependency injection"}
    ],
)

for block in response.content:
    if block.type == "text":
        print(block.text)
```